**How big is one run of the latency notebook?**

About a minute is what a full pass takes through the Claude Cookbook's Python notebook "Multi-agent teams under latency pressure and budgets": it performs a single short team run using `claude-fable-5-1` with effort set to `xhigh`. Spending is bounded in two ways. The lead agent may make at most forty calls and each helper at most fifteen. No more than four helpers work at the same time, a ceiling that exists to control cost and is separate from the timing technique. The constant behind that ceiling is `MAX_HELPERS = 4`.